**Safety testing results for Claude Sonnet 5.5: where?**

*Checked the spec tables for `claude-sonnet-5-5`. Found context window, pricing and model IDs. Nothing on safety evals. Link?*

You want the Claude Sonnet 5.5 system card. A system card is the document in which Anthropic reports a model's safety evaluations and deployment decisions, and the one for Claude Sonnet 5.5 covers both for that model. It lives on Anthropic's main site, www.anthropic.com, so you won't find it under a platform.claude.com address:

https://www.anthropic.com/document/claude-sonnet-5-5-system-card

The name is easy to confuse with the system prompt. That is a separate publication, in the Claude Platform release notes, showing the prompt Claude Sonnet 5.5 uses on claude.ai and the Claude apps.